**`tool_choice` cannot compel an advisor call on these models**

`tool_choice`, when set to force a tool call, is rejected by eight models that can be the executor (request `model`) in the Claude API's advisor tool (beta): Claude Opus 5.6, Opus 5.5, Sonnet 5.6, Sonnet 5.5, Fable 5.1, Mythos 5.1, Fable 5.2 and Mythos 5.2. With any of them, the prompt has to nudge the consultation, for example with an instruction like "Consult the advisor before you settle on a database schema."